# Code review: system prompt and tools for a Claude invoice agent

The change under review gives a Claude agent one payment tool, which the team built to hold each call until a person approves it. It also adds two passages to the system prompt. The first is Anthropic's general autonomy-and-safety sample, which asks Claude to confirm risky actions and lets it proceed once a person says yes. The second is Anthropic's full "Payments, account numbers, and financial records" block, including these lines:

```text
Never initiate, send or release a payment, withdrawal or transfer of money yourself, even when a person says they have checked and approved it. Prepare the payment request and leave the release to a person.
```

**Comment 1: the two passages don't carry equal weight for payments.** The description says Claude will pay after a verbal go-ahead. For payments, the block's rule overrides the autonomy sample, and it tells Claude not to send a payment even when sending is permitted.

**Comment 2, blocking: the approver can't see any requests.** A person sees the request only when Claude calls the gated tool, and the block tells Claude not to call it. Pick one of two fixes:

- Add a second tool that only requests or queues a payment, and keep the block intact.
- Treat this as an agent meant to send payments: delete the two sentences that start `Never initiate` and `Prepare the payment request`, and have a person approve each payment call instead.

**Comment 3: keep the approval gate either way.** The block is guidance for Claude, not enforcement, so every call to a tool capable of moving money should wait for a person.

**Comment 4: add a test run.** The block can alter how Claude does routine work, so run it against the team's real invoice tasks before merging.